A pharmacist reviewing charts for a drug-safety study notices a note listing a dose that looks wrong to him, and another note that never names a condition the patient's medications strongly suggest. He wonders what an automated extraction should record in each case. The clinical-note-extract skill in Anthropic's anthropics/healthcare GitHub repository gives Claude a firm rule to restate to itself before reading: "the note is the only source of truth." Clinical knowledge from training is not admissible. If the note says something medically wrong, Claude is told to extract it as written. If the note omits something Claude "knows," the value is `null`. Under that rule, the odd dose is recorded as the note states it, and the unnamed condition comes back as `null`.